Once a shopper reaches checkout, a furniture-store assistant should stop looking up products and just summarize the cart. Its code does this by deleting the tool definitions from the final request.

That shortcut conflicts with preserved thinking on the Claude API, where a replayed `thinking` block is checked against an unchanged prefix, and the tool set is part of what gets compared. Never turn tool use off by removing `tools`. Keep the array as it was and add:

```json
"tool_choice": {"type": "none"}
```

This switches tool use off, and `tool_choice` is not part of the compared prefix today, so changing it mid-conversation is not an edit. The same rule applies to any library, proxy or gateway that disables tools on a caller's behalf.